**`.js` and `.ts` files in a Claude Code mod**

Claude Code loads `.js` and `.ts` files directly when it runs a mod, which is a plugin whose entry file (the hooks module) contains functions called on events. As a result, writing a mod by hand doesn't call for Node.js, a bundler or a build step. A hooks module such as `hooks/register.js` is saved as it is and Claude Code reads it. Mod authoring needs Claude Code v2.1.287 or later.